**Zero data retention and model choice**

An organization operating under zero data retention can't assume that every Claude model is open to it, because retention requirements can be specific to a model. Some models need data to be retained for 30 days, and using them under zero data retention takes express authorization from Anthropic. Claude Fable 5 carries this 30-day requirement, and so do the two models released on September 1, 2026: Claude Fable 5.1 and Claude Mythos 5.1.